Eric Liu, product manager at Notion, said in a Q&A with Anthropic that solving automated agent workflows and solving permissions and collaboration problems "go hand in hand." His example was a shared task board with 20 or 30 people working on it, where the challenge is to make sure the right person is brought in at the right point. He was discussing Notion's External Agents feature, built on Claude Managed Agents.